"Which certificate do I upload, and which stays on the machine?" asks a developer at a piano-tuning marketplace, looking at two `.crt` files she made while connecting Claude to her private scheduling tools.

She is setting up an MCP tunnel, the Claude Platform research preview feature for reaching a private MCP server. In the tunnel stack, the proxy container terminates inner TLS, and it does so with a certificate signed by a certificate authority (CA) that she controls. The quickstart uses the two files differently.

The CA certificate, `data/ca.crt`, is what the Claude Console receives, through **Add certificate** on the tunnel detail page.

The server certificate and its key are for the proxy, whose config points at them:

```yaml
tls:
  cert_file: /data/tls.crt
  key_file: /data/tls.key
```

So her upload is `ca.crt`, not `tls.crt`.